Having asked for 720p H.264 video, a developer at a sports-analysis club finds that his Zoom capture app behaves as though the picture settings were never given. His code configures sound first and picture second, using the `@zoom/rtms` SDK that receives RTMS meeting media.

The order is the likely cause. The RTMS SDK quickstart in the partner-built Zoom plugin (anthropics/knowledge-work-plugins) says that when video parameters are ignored, the fix is to call `setVideoParams` before `setAudioParams`. He swaps the two calls and joins afterwards:

```javascript
client.setVideoParams({
  contentType: 3,    // RAW_VIDEO
  codec: 7,          // H.264
  resolution: 2,     // HD (720p)
  fps: 25,
  dataOpt: 3         // Single active speaker
});

client.setAudioParams({
  contentType: 2,    // RAW_AUDIO
  codec: 4,          // OPUS (default)
  sampleRate: 3,     // 48kHz
  channel: 2,        // Stereo (only with OPUS)
  dataOpt: 2,        // AUDIO_MULTI_STREAMS (per-participant)
  duration: 20,      // 20ms chunks
  frameSize: 960     // Samples per frame
});

client.join(payload);
```